**My colleague told me monday's meeting tool produces notes just for people to read afterward, and that the agents can't use them. Is she correct?**

She is mistaken, according to monday's Claude Marketplace listing. The feature is called AI Notetaker, and the listing says it "turns every meeting into notes and action items your team and agents can act on." It therefore produces two outputs, notes and action items, and both the human team and monday's agents are named as able to act on what it produces. The listing files this capability under the heading "Turn meetings into action." Meetings are also among the materials, along with docs, boards and data, that the listing says monday's AI runs on.